**Q: I've used skill-creator's benchmarks and A/B comparisons before. On Claude.ai I should still get both, just more slowly, correct?**

No, both are skipped on Claude.ai. The skill-creator skill in the anthropics/claude-plugins-official repository tells Claude to leave out quantitative benchmarking there, because benchmarking relies on baseline comparisons, and those aren't meaningful without subagents. Claude.ai doesn't have subagents. Blind comparison, the skill's blind A/B comparison between two outputs, requires subagents too, so the instruction is to skip it as well. In place of numbers, Claude is told to focus on qualitative feedback from the user, meaning your own judgment of each test output.